**Q: JSON please: a Claude Managed Agents definition with no improvised agents, one named subagent plus self-copies, and a version-pinned agent for workflows.**

```json
{
  "multiagent": {
    "type": "multiagent_20261001",
    "subagents": {
      "type": "enabled",
      "inline_agents": { "type": "disabled" },
      "predefined_agents": ["agent_01J8XkN5uT3vHpLqRfWdY2", { "type": "self" }]
    },
    "workflows": {
      "type": "enabled",
      "inline_agents": { "type": "disabled" },
      "predefined_agents": [
        { "type": "agent", "id": "agent_01Lm4cV8yQ2tNs7XbKdR5h", "version": 2 }
      ]
    }
  }
}
```

Both `inline_agents` settings are disabled, so neither the agent nor a workflow can define unsaved agents. For direct delegation, the string entry references one saved agent and `{"type": "self"}` allows copies of the agent itself. A workflow, the background program that runs many agents, can use version 2 of a different agent. Keep each list non-empty, because disabled inline agents with an empty list returns a 400 error. Managed Agents is in beta, and Amazon Bedrock doesn't accept this type.